**Does the clock on an Inference hooks file verdict start after my server has received the upload, or earlier?**

Earlier. **File verdict timeout (ms)** covers the entire exchange, so time spent sending the file frame to your AI security server is part of the budget. File checks (beta) in Claude Enterprise's Inference hooks have this timeout separately from prompts. It accepts 1 to 10,000ms and defaults to 10,000ms, which is already the maximum. Any verdict that takes longer counts as an unreachable server.

You'll find the field under **Check files**, along with **Largest file size (MB)**, and both can be edited while that switch is off. Click **Save changes** or press Enter to store an edit; **Discard** drops it.